**Reusing single sign-on, SCIM, and verified domains for Claude Desktop 3P**

A company whose Claude organization has already verified its domain can carry that single sign-on connection, SCIM directory, and set of verified domains into a new organization for Claude Desktop 3P, leaving the older organization untouched. The step that makes this happen is giving the existing organization's Primary Owner as the Primary Owner of the new Enterprise Admin Console organization. Order matters for a company requesting more than one new organization: the second request should wait until the first organization has verified the Primary Owner's email domain.